A migration from the earlier Claude in Slack to Claude Tag is complete when three things are visible in the Claude Tag admin settings. The workspace is listed under **Connected workspaces** on the **Slack** page. The **Slack** page's **Claude Tag version** reads **New**. Finally, no row on the **Channels** tab shows **legacy Claude in Slack**, the marker for a workspace or channel still on Legacy.